**A Linux workstation with an older Go release**

A Linux machine running a Go version below 1.26.11 does not meet the requirement for building Anthropic's command-line tool from source with `go install github.com/anthropics/anthropic-cli/v2/cmd/ant@latest`. The Homebrew command, `brew install anthropics/tap/ant`, is offered for macOS. That leaves the install script, which serves Linux as well as macOS and Windows Subsystem for Linux (WSL):

```bash
curl -fsSL https://platform.claude.com/install/ant.sh | sh
```

Any of the three routes, where its conditions are met, installs the same Claude API tool, the `ant` CLI.